# Questions about a short talking-head clip in QuickDesign

These answers follow the QuickDesign skill, which belongs to the quickdesign plugin in the anthropics/claude-plugins-community GitHub repository and covers Seedance 2.0 Reference-to-Video (R2V).

**My script is one line. Should I use `seedance-2.0-i2v` instead?**
No. The skill tells Claude that brevity is no reason to downgrade from `seedance-2.0-r2v`. By its account, R2V does single shots of 4 to 15 seconds just as well as multi-segment videos and has strictly more capability.

**How can I confirm the model's current details and price?**
Two QuickDesign CLI commands report live facts. One filters the registry for the model's entry, and the other computes an exact cost, shown here for 12 seconds at 1080p.

```bash
quickdesign video models | jq '.data[] | select(.slug=="seedance-2.0-r2v")'
quickdesign cost seedance-2.0-r2v -d 12 -r 1080p
```

**Would describing my speaker in detail help the likeness?**
It works against it. `@Image1`, the label for the first reference image, already shows the person. The skill marks as wrong a prompt beginning "A young man with messy brown hair, a short beard, wearing a black t-shirt" and prefers `@Image1 in the same setting`. Its reasoning is that wordy re-description dilutes the reference anchor, so that face, hair, wardrobe, setting and smaller props drift across segments.

**Why is there music under the voice when I never asked for any?**
Seedance 2.0 R2V layers a music track by default whenever a prompt contains quoted speech. Adding `No music score.` suppresses it.

**Should I also list the background sounds to keep?**
The skill advises against enumerating ambient sounds, because over-prescribing them leaves the audio feeling scripted.